A biologist starting a new project spends her first weeks on early groundwork: reading what has been published, analyzing genomic data, and deciding which of several candidate targets deserves attention first. She uses Claude already and wonders whether it can reach the tools and databases that this stage depends on.

Bio Research, a plugin in the Claude marketplace, is built for that stage. It connects to preclinical research tools and databases, and its listing names three areas: literature search, genomics analysis and target prioritization. Its stated purpose is to accelerate early-stage life sciences R&D, and those three areas match the three tasks on her list. To get it, she opens the Bio Research page at https://claude.com/marketplace/plugins/bio-research and selects "Add to Claude".